**Q: 128K output tokens isn't enough for our long generation jobs on Claude Sonnet 4.6. Is that a hard ceiling?**

It is the ceiling for the synchronous Messages API, but batches can go higher. On the Message Batches API, Claude Sonnet 4.6 supports up to 300K output tokens when you send this beta header:

```
output-300k-2026-03-24
```

Both conditions matter: the request must go through the Message Batches API, and it needs the header, since the feature is in beta. The same header gives 300K output on Claude Opus 5.5, Claude Opus 5, Claude Sonnet 5.5, Claude Sonnet 5, Claude Haiku 5.5, Claude Opus 4.8, Claude Opus 4.7 and Claude Opus 4.6.